A screenplay-feedback service validates its configuration at startup. The developer wants the check to pass only when the chosen model can reason through plot structure before giving notes, and the service is standardizing on Claude's 5-series and preview models.

What the check should test for is support for thinking, the Claude Platform feature that lets Claude work through a problem ahead of its answer. A Python allowlist for these models looks like this:

```python
THINKING_MODELS = {
    "claude-fable-5-2", "claude-fable-5-1", "claude-fable-5",
    "claude-mythos-5-2", "claude-mythos-5-1", "claude-mythos-5",
    "claude-opus-5-6", "claude-opus-5-5", "claude-opus-5",
    "claude-sonnet-5-6", "claude-sonnet-5-5", "claude-sonnet-5",
    "claude-haiku-5-5",
    "claude-mythos-preview",
}
```

Fable, Mythos, Opus and Sonnet each contribute three 5-series IDs, and Haiku contributes one. `claude-mythos-preview` supports thinking as well, though its name has no version number. Several Claude 4-series models also support thinking, so the set would need more entries if the service allowed them.